An asterisk caught the eye of a client of a sheet-music search tool. In a role's trust policy for its Amazon S3 bucket, one statement applies to everyone, and the client fears that the door is open.

The statement is a Deny. It is `OnlyNamedRolesMayRemove`, on the transcripts and review roles in the Enterprise Frontier Safeguards (EFS) Terraform setup file for Claude Platform:

```hcl
Effect    = "Deny"
Principal = { AWS = "*" }
Action    = "sts:AssumeRole"
Condition = {
  ArnNotEquals = {
    "aws:PrincipalArn" = each.value.removal_callers
  }
  StringEquals = {
    "sts:SourceIdentity" = each.value.removal_identity
  }
}
```

It applies when the source identity equals the role's removal identity and the caller's ARN is not among its removal callers. Only those named callers can assume the role with that identity. The published file is for review only; the client runs the file from the **Connect storage** dialog box.